A crop-planning company is moving its data-pipeline agent to Claude Mythos 5.2. The agent's harness, the code and instructions wrapped around the model, was written for earlier models and is thick with cautionary rules. The team wants tested wording and a sensible order of work.

The Claude Platform page "Prompting Claude Fable 5.2" fits, because it applies to both Claude Fable 5.2 and Claude Mythos 5.2. It supplies prompt text and advice on effort, early stopping, approvals, code ownership, progress updates, subagents, built-up caution, instructions and harnesses written for earlier models, and reports and refusals. It also gives the order in which to apply that advice, so the team can follow that sequence as it revises the harness. The page can be fetched as Markdown:

```bash
curl https://platform.claude.com/docs/en/build-with-claude/prompt-engineering/prompting-claude-fable-5-2.md
```